**The description of a custom skill**

The `description` in a custom skill's `SKILL.md` frontmatter is what Claude reads before it decides whether to load the skill. For that reason it should be specific. State when the skill applies, and use the words that a request for that task would contain. A skill for a team's report format, for example, should describe the situation in the terms people use when they ask for that report.